A graduate student added a line to her thesis-building script so each chapter would begin on a fresh sheet, and now Word refuses to open the file. The likely cause is a standalone `new PageBreak()`. In the `docx` JavaScript library, a `PageBreak` must always sit inside a Paragraph, since on its own it creates invalid XML that Word cannot open. The `docx-js.md` tutorial in the resume-generator demo of anthropics/claude-agent-sdk-demos shows two working options:

```javascript
// Manual page break
new Paragraph({ children: [new PageBreak()] }),

// Page break before paragraph
new Paragraph({
  pageBreakBefore: true,
  children: [new TextRun("This starts on a new page")]
})
```

She can wrap her existing break in a Paragraph, or set `pageBreakBefore: true` on the first paragraph of each chapter so that it starts on a new page.